**Q: Capacity planning: do Claude's Messages API and Message Batches API draw on one shared rate limit?**

They don't. Usage of the Message Batches API does not affect your Messages API rate limits, so a large asynchronous evaluation run takes nothing from the limits that govern your synchronous calls.

Plan for batches separately, because the Batches API has limits of its own, of two kinds. One is based on HTTP requests to the API. The other limits the number of requests in need of processing. A scheduler that submits batches has to stay within both.